A terminal that already has an API key exported will send the wrong credential for customer-owned storage setup. This Enterprise Frontier Safeguards feature (beta, Claude Platform) needs an `org:admin` access token on every Admin API request for a Google Cloud Storage bucket, yet the `ant` CLI picks the API key if it finds both credentials. To make `ant` send the token, clear `ANTHROPIC_API_KEY` and store the token in `ANTHROPIC_AUTH_TOKEN`.

```bash
unset ANTHROPIC_API_KEY
export ANTHROPIC_AUTH_TOKEN="<org:admin token>"
```